Lucía has just become an administrator of her startup's Anthropic organization and wants to tidy up its access roles. Before planning any edits, she has to learn which roles are hers to alter or remove. The Anthropic Terraform provider, in public beta, answers this through the `source` attribute of its `anthropic_rbac_role` data source. According to the schema, a built-in RBAC (role-based access control) Role, `source.built_in`, is provisioned by Anthropic, and the organization's administrators cannot change or delete it. A custom role, `source.custom`, is one that the organization's administrators can change and delete.

```hcl
variable "role_id" {
  type = string
}

data "anthropic_rbac_role" "candidate" {
  rbac_role_id = var.role_id
}

output "role_source" {
  value = data.anthropic_rbac_role.candidate.source
}
```

Lucía puts only custom roles on her cleanup list. More values of `type` may be added, so she does not treat a role as custom merely because it is not built-in.